To reproduce the spec and the design explorations, a user has to run the prompts personally, since only the prompts are provided for those steps. They are stored as `PROMPT.MD`, one in the phase 1 folder and one in the phase 2 folder of Anthropic's How We Claude Code workshop. The fully built artifact in that workshop is phase 3.